**Reviewing a teammate's pull request for our self-hosted Claude Managed Agents mail settings. Anything wrong with this line?**

```yaml
from: "Agent Alerts <cma-server@example.com>"
```

Yes, the "Agent Alerts" part has to go. That text is a display name, and `mail.from` can't include one. The setting holds only the address that the server's emails come from, so ask for this:

```yaml
mail:
  host: smtp.example.com
  from: cma-server@example.com
  recipients:
    - alerts@example.com
```

Deleting the line isn't a fix, because `mail.from` (environment variable `CMA_MAIL__FROM`) is required and has no default. When other `mail` settings such as the host are present and the sender is missing, the server doesn't start.